**Decision guide: adding Claude to a call with outside guests**

Claude Meetings, which Anthropic released in beta on November 12, 2026, treats calls differently when people from outside the organization attend. Four questions help decide whether to add Claude to such a call.

*Does your plan allow it?* Team plans let Claude join calls with outside guests by default, though an admin can switch that off. Enterprise plans start from the opposite setting: Claude stays out until an admin allows it, and until then it leaves a call if an outsider joins partway through.

*Do you need Claude to answer in the call's chat?* On calls with outside guests it posts its notice in the chat but does not reply there.

*Have the guests agreed to be transcribed?* What guests say goes into the notes and the transcript. Anthropic's advice is to make sure everyone on your calls is OK with being transcribed before adding Claude or turning on auto-join. Claude enters a call either because someone adds it or because someone has auto-join on, so the check applies to both routes.

*Whose connected tools can Claude use?* Claude uses each person's connected tools with that person's permission. It asks the first time and treats a yes as applying going forward. For now, a request made out loud leads Claude to ask every time, so that it can confirm who is speaking.